Finding where a legacy system's execution begins, and connecting its code to its storage, becomes guesswork if certain files are missing from the tree. Those files include JCL, CICS CSD, `web.xml` or route configs, and the definitions for cron jobs and schedulers. That is the reasoning the modernize-preflight command of the code-modernization plugin for Claude Code gives for searching for deployment and config descriptors in its source-completeness check, Check 4.